**Discarding a response isn't enough when the thread keeps it**

Recovery from mismatched structured output begins with leaving the bad response out of the history, yet on a Claude API message thread that response can remain in the thread. The way around it is a new thread without the response, with the request sent again as a new create request. Streaming code on threads should also expect an `error` event to end the stream when a strict tool call was partly delivered. Both behaviors belong to `schema_enforcement_failed`, on models later than Claude 5.5.